Why can't an organization call Claude as often as it likes? The Claude API has capacity to manage and misuse to prevent, and those are the two reasons for restricting usage. The restrictions take the form of a maximum monthly cost and of per-minute maximums on requests and tokens. The monthly one is known as a spend limit, and the per-minute ones are known as rate limits.